The lawyer for a regional bus operator is reading a contract for an AI scheduling service and asks what happens if it breaks, whether a person can step in, and how anyone could inspect it. According to the vendor-ai-review skill in Anthropic's claude-for-legal repository, part of the ai-governance-legal plugin, a review covers all three. Incident notification concerns how and when the customer is told if the AI system fails, is compromised, or produces systematic errors affecting it. Human review rights concern whether the customer can require human review of outputs in specific cases and whether it can appeal or dispute an AI decision. Audit and auditability concern any audit rights, with SOC 2, third-party audits and bias testing results as the items to look for. Claude extracts what the contract says on each and sets it against the team's playbook.